**Can I just copy my Idira SWA token to my laptop and drop it into one of those online JWT decoders? I'm debugging Claude API auth.**

No. That token is a JWT-SVID, a live credential that Idira Secure Workload Access (SWA) issues so your workload can get an Anthropic access token through Workload Identity Federation. Never paste it into a web-based decoder. Decode it where the workload runs, which shows you what SWA issues to that workload. In Kubernetes, use `kubectl exec` in your application container. On virtual machines and bare-metal hosts, run the decoding command as your workload's user. The claims to inspect are `iss`, `sub` and `aud`, plus the lifetime, which is `exp` minus `iat`.